The error from a failed run of a paused Claude Managed Agents deployment is exposed by the Anthropic Terraform provider two levels down, at `paused_reason.error.error`. The outer `error` is one of a pair of nested attributes, and its sibling is `manual`. Neither can be set in a configuration, because both are read-only, as is their parent, the `paused_reason` attribute of `anthropic_beta_deployment`.